**I'm estimating costs. Can I model each advisor consultation as a flat amount, then cut it by turning on caching?**

A flat figure will be wrong for long sessions. In Claude Managed Agents (beta), each consultation of the advisor, a model that the agent asks for guidance mid-turn, sends it the primary thread's conversation so far. A consultation late in a long session therefore uses more input tokens than an early one.

Price those tokens at the advisor model's rates, since consultations are billed that way.

Caching has no switch to turn on. Prompt caching on the advisor's side is automatic, and the `advisor` setting holds only `type` and `model`. Cache read prices differ by model, so don't apply one figure across advisors. Amazon Bedrock doesn't offer advisor models.